**Comparison: four kinds of incoming webhook in a multi-tenant Zoom app**

An app published on the Zoom App Marketplace handles webhook events for many customer accounts. The Marketplace Publishing & ISV Guide in the partner-built Zoom plugin (anthropics/knowledge-work-plugins) has example handlers that treat four cases differently. An installation here means the stored record of a customer account that has installed the app.

| Case | What the handler does | Response |
|---|---|---|
| Signature check fails | Stops before routing | 401 "Invalid signature" |
| Account has no installation | Logs the unknown account | 200 |
| Account is installed | Dispatches by event name, such as `meeting.started` or `recording.completed` | 200 |
| Event is `app_deauthorized` | Deletes the account's installation row | 200 |

The first three cases come from the routing handler. Signature verification happens first. After that, the handler reads `event` and `payload` from the request body and identifies the customer by `payload.account_id`:

```javascript
if (!verifyWebhookSignature(req)) {
  return res.status(401).send('Invalid signature');
}

const { event, payload } = req.body;
const accountId = payload.account_id;

const installation = await getInstallation(accountId);
if (!installation) {
  console.log(`Webhook for unknown account: ${accountId}`);
  return res.status(200).send(); // Still return 200
}

await processEventForCustomer(accountId, event, payload);
res.status(200).send();
```

An invalid signature and an unknown account both end processing early, yet only the invalid signature gets an error status.

The fourth case, shown in a separate example, applies when a customer uninstalls the app:

```javascript
if (event === 'app_deauthorized') {
  const accountId = payload.account_id;
  await db.query('DELETE FROM zoom_installations WHERE account_id = $1', [accountId]);
  await cleanupCustomerData(accountId);
}
```

The guide marks the `cleanupCustomerData` call as optional, for deleting customer data per compliance requirements.